The maker of a crossword-generating app wants a small widget that shows how much money Claude has cost. In her access checklist she writes down `usageAnalytics.list`, reasoning that consumption and spend are the same report.

On Claude Models on Google Cloud (Anthropic managed), they are authorized separately. Spend data comes from this route:

```
GET /v1/organizations/analytics/cost
```

It requires the IAM permission `costAnalytics.list`. The permission she noted, `usageAnalytics.list`, authorizes the two usage routes and does not cover the cost route. A caller without `costAnalytics.list` receives an HTTP 403 error from Google Cloud.

Of the three predefined roles, only `roles/claude.admin` includes `costAnalytics.list`; `roles/claude.user` and `roles/claude.viewer` lack it. She corrects the checklist and grants the Admin role, on the Google Cloud project, to the identity that feeds the widget.